**Finding out that a task paused by a usage limit has resumed**

A claude.ai usage limit can pause a Claude Code task, and Claude Code can pick it up again when the limit resets. You may also unblock it sooner from inside Claude Code by switching models, adding usage credits or upgrading your plan, subject to a model-setting exception. Either way, the notification type Claude Code sends on continuing is `quota_auto_resume_fired`. On v2.1.234 or later, a `Notification` hook with that matcher runs your shell command at that moment.